Instead of a tidy sentence, the terminal of a Go astronomy Q&A tool fills with struct fields, because its developer printed Claude's whole reply object. She only wants the words of the answer.

The Claude API Go SDK returns the reply as a list of content blocks in `response.Content`, and each block has a type. To get the text, the code loops over the list, calls `block.AsAny()` on each block and type-switches on the result:

```go
for _, block := range response.Content {
    switch variant := block.AsAny().(type) {
    case anthropic.TextBlock:
        fmt.Println(variant.Text)
    }
}
```

Inside the `case anthropic.TextBlock:` branch, `variant` is a text block and `variant.Text` holds the string she is after. Blocks of any other type match no case in this switch, so the loop prints nothing for them.